**What's a good prompt for using Claude as a translator between a fixed pair of languages?**

Name both languages: the one the text arrives in and the one you want back. For German input and Korean output, the instruction looks like this:

```
Translate the user's message from German to Korean. Respond with only the translation.
```

The first sentence identifies the input and output languages, so Claude has nothing to infer about either. Stating both explicitly improves reliability, even though Claude can detect languages automatically. The second sentence asks for the translated text alone. The system prompt is the most reliable place for language instructions on Claude Platform, since it applies consistently on each turn. Swap in your own pair of language names as needed.